A hotel group's IT manager wants one rule per Microsoft action for all staff using Claude, instead of emailing everyone instructions. Team and Enterprise plans let an Owner set an organization-wide limit for each tool of the Microsoft 365 connector:

1. Go to **Organization settings > Connectors**, open the menu in the **Microsoft 365** row, and select **See details**. If there are tabs, open **Tools** or **Configuration**.
2. Find **Tool permission restrictions** or **Tool permissions**.
3. In each tool's row, select **Always allow**, **Always ask**, or **Blocked**. Hovering over a button shows its name.

If the list is empty, the manager must connect their own Microsoft account first. On Enterprise plans, a member whose custom role sets **Libraries** to **Can manage** can set these limits too.